How much saved data a marketplace-installed Claude Code plugin holds is reported in the JSON field `dataDirSize`, which carries `bytes` and `human` values. No such field appears for a missing or empty directory, and `dataDirUnreadable` is `true` when an existing directory couldn't be measured. You can measure every installed plugin or narrow it to one `name@marketplace`. If that name lacks an install record, you get no list, only exit code `1` and `--data-size names a plugin that is not installed`. The flag is `--data-size` on `claude plugin list`, and it has no effect without `--json`.

```bash
claude plugin list --json --data-size
```